Why does a climbing gym's route-recommendation bot reuse its earlier work on some requests and start over on others? The developer compares two prompts and finds them equivalent. In one, a route record lists the grade before the wall name, and in the other the keys are swapped. One request also carries an extra booking tool.

Prompt caching on the Claude API doesn't compare meaning. Its cache key comes from the exact bytes of the rendered prompt up to each breakpoint, which is a block marked with `cache_control`. A reordered JSON key or a single different tool makes the two prompts diverge, and a difference at position N invalidates every breakpoint at a position of N or later.

To get matches, the code should emit JSON keys in the same order every time and send an identical tool list on requests that are meant to share a cache.